**Sampling parameters when Claude runs on several platforms (`anthropic` Python SDK 1.x)**

A codebase may reach Claude through the Claude API, Amazon Bedrock and Google Cloud Vertex AI. The SDK 1.x method signatures no longer take the sampling parameters `temperature`, `top_p` and `top_k`, so for each call that depends on one, the first thing to establish is whether its pinned model is still served on that call's platform.

Bedrock and Vertex AI decide their own retirement schedules. The older Claude models that each platform continues to serve accept all three parameters. When the platform has already retired the pinned model, the sampling question waits: a replacement model is chosen first, and whether the setting lives on depends on that replacement.

Replacements fall into three groups on API version `2023-06-01`:

| Model | Behaviour |
|---|---|
| Claude Opus 4.6, Sonnet 4.6, Haiku 4.5, and Opus 4.5 until its retirement on 2027-01-22 | Accepts the parameters |
| Claude Sonnet 5.6, Sonnet 5.5, Sonnet 5, Haiku 5.5 | Rejects non-default values |
| Claude Opus 4.7 and later | Returns 400 whenever one is present, even at the default |

API version `2026-10-21` rejects the parameters on every model.

A setting that survives needs an accepting model, version `2023-06-01` and code that visibly depends on it. On an ordinary call it travels in `extra_body`, whose contents are merged as-is into the request JSON:

```python
client.messages.create(..., model="claude-sonnet-4-6", extra_body={"temperature": 0.2})
```

A `messages.batches.create()` request is handled differently. There the key simply stays inside that request's `params` dict.